**Q: Where do I put standing instructions, like telling Claude to act as a cooking tutor?**

Put them in the `system` parameter. In the Claude API's beta Messages API (`POST /v1/messages`), `system` holds the system prompt, which is a way of providing context and instructions to Claude, such as a particular goal or role. It is an optional body parameter that sits alongside `messages`:

```json
{
  "system": "You are a cooking tutor for beginners.",
  "messages": [
    {"role": "user", "content": "How do I poach an egg?"}
  ]
}
```

The parameter has two accepted forms. A plain string, as in the example, is one. The other is an array of text blocks (`BetaTextBlockParam`).